Over several years, a cooking magazine has published four separate pages about sourdough starters. A colleague tells the managing editor, Hannah, that the pages must be hurting each other in search and should be merged today. She wants to look at evidence first and keep a way to undo whatever she decides.

Automations.app's Search Console Skills plugin, listed in the Claude marketplace, includes `sc-competing-url-treatment` for such cases. The listing says that the skill evaluates overlapping URL evidence and designs a reversible editorial treatment decision. It does so without assuming cannibalization, the term for a site's own pages competing against one another, and without automatically consolidating pages. The colleague's theory is thus not taken as the starting point, the four pages are not merged automatically, and the decision that Hannah receives is designed to be reversible.